**Q: I expected Cowork's telemetry to hold Claude's whole answer, thinking included. Instead some events just say `<REDACTED>`. What is actually stored?**

The `response` attribute on Cowork's `assistant_response` OpenTelemetry event holds less than you expected. It contains text output only, and thinking content is excluded. Long text is truncated to 60 KB. The value you noticed appears when model response capture is disabled: Cowork puts the literal string `<REDACTED>` in `response` in place of the text. Capture is governed by the content capture settings, which decide what events carry beyond metadata. The event requires Claude desktop app version 1.17377 or later, and monitoring is a Team and Enterprise plan feature.